Regression to the mean is one of two problems guaranteed by hand-picking an eval's train slice from its worst-scoring cases: selected for low baseline scores, those cases "improve" on re-run through chance alone. The second problem concerns the analyzer, which studies train results and proposes fixes during a hillclimb (iterative improvement of a Claude API prompt or configuration). Shown nothing but pathological cases, it produces fixes aimed at the tail and not at the population.